**Q: Just checking before I set this up for the team: shared permission rules for a Claude Code project go in `.claude/settings.json`, yes?**

Yes. Claude Code version 0.2.67 let shared project permission rules be saved in this file:

```
.claude/settings.json
```

It is the only change that the changelog lists for 0.2.67. Take care not to confuse it with the similarly named `.claude.json`. A later release, version 1.0.7, migrated the `allowedTools` and `ignorePatterns` settings out of `.claude.json` and into `settings.json`.